**Tests should fail fast, but one production call needs extra persistence**

*Do I need some retry policy type, or a second wrapper? Rust, Anthropic SDK.*

A single method, `max_retries()`, handles both, and its position decides its scope. On the client builder it sets the default for all requests, and `0` disables retries, which suits your tests:

```rust
let client = ClientBuilder::from_env().max_retries(0).build()?;
```

Chained onto a call before `.await`, it configures just that request:

```rust
let message = client.messages().create(params).max_retries(5).await?;
```

If you set neither, the Anthropic Rust SDK retries eligible errors, such as timeouts and 429 responses, up to two times for three attempts in all. The SDK is in beta.